To read the history of changes in a memory store through Amazon Bedrock, a developer places the AWS region in the host name and the store's `memstore_...` ID in the path, then sends a GET request:

```
GET https://bedrock.$AWS_REGION.amazonaws.com/anthropic/v1/memory_stores/$MEMORY_STORE_ID/memory_versions
```

The region sits between `bedrock.` and `.amazonaws.com`, while the store ID sits between `/anthropic/v1/memory_stores/` and `/memory_versions`. This address belongs to List Memory Versions, a beta operation of the Claude API on Amazon Bedrock.